**`GITHUB_TOKEN` as a sample credential for checking the gateway**

`GITHUB_TOKEN`, an environment variable credential that lists `api.github.com`, makes a convenient test of the egress gateway on self-hosted Claude Managed Agents. Create a session with the vault that holds the credential, and have the agent run:

```bash
printenv GITHUB_TOKEN
curl -sS -H "Authorization: Bearer $GITHUB_TOKEN" https://api.github.com/user
```

The first line should print a placeholder beginning with `cma_ph_`. The second should print the profile of the GitHub account that owns the token, because the gateway put the token in place of the placeholder.